Answers about rare shrimp species in an aquarium-care app have become thin since the developer limited the agent to four hobby sites. The logs show no failed tool calls, so the developer rules out the new limit and starts rewriting the prompt.

Clean logs prove nothing here. In Claude Managed Agents, `web_search` gives no error for results outside its domain list, meaning the `allowed_domains` or `blocked_domains` on its `configs` entry. It silently omits them. `web_fetch` behaves differently: a call for a URL outside its list returns an error result to the agent, with `is_error: true` on the `agent.tool_result` event.

The developer should therefore review the search tool's `allowed_domains` and add any shrimp-keeping site that belongs there. A listed domain covers itself and its subdomains, so `example.com` also admits `forum.example.com`.